The MCP Gateway is the Anthropic-provided component that a customer deploys for MCP Tunnels, the private beta feature connecting Claude to MCP servers in a private network. It has three jobs. It terminates the inner TLS layer, which encrypts payloads from Anthropic's backend to the gateway. It validates upstream IPs to help prevent SSRF (request forgery) attacks. It also uses the subdomain to route each request to the correct MCP server.